Hourly monitors, nightly triage runs and weekly scans add up once many teams in one company automate them with Claude Managed Agents (beta). When the total nears a thousand recurring schedules, the company is approaching the platform's cap on scheduled deployments, which is 1000 per organization. Each scheduled deployment creates sessions autonomously on a cron timetable, and Anthropic support is the contact for an organization that needs a higher number.